**Still on `claude-sonnet-4-6` and wanting shell commands**

A project pinned to `claude-sonnet-4-6` can have the model request shell commands through the Claude API without changing models. The same is true for projects on `claude-haiku-4-5-20251001`, `claude-opus-4-5-20251101`, `claude-opus-4-6`, `claude-opus-4-7` or `claude-opus-4-8`. Each of these Claude 4-generation models is supported by the bash tool (`bash_20250124`), a client tool whose commands are run by the project's own application.